To see message and tool content in the OpenTelemetry spans that the Claude API exports, on top of the metadata from `metadata_only` mode, you must change the telemetry destination's content mode. One group can't do this: organizations under a data-handling restriction, HIPAA being an example. They receive only metadata, and an existing destination with the richer setting is no exception. For other organizations, the setting is `traces.content_mode` with the value `"content"`.

```json
{
  "endpoint_url": "https://gateway.example.com",
  "workspaces": { "type": "all" },
  "traces": { "content_mode": "content" }
}
```